**Welcome note to a new teammate working with Claude from C#**

Before you pick up a ticket, get one message through the Claude API with the Anthropic C# SDK. Run `dotnet new console` and then `dotnet add package Anthropic`. Those two commands give you the `.csproj` and the package reference. Your own code lives in `Program.cs`, and `dotnet run` executes it. Paste in the following, which compiles without changes:

```csharp
using System;
using Anthropic;
using Anthropic.Models.Messages;

AnthropicClient client = new();

var message = await client.Messages.Create(new MessageCreateParams
{
    Model = "claude-opus-5-6",
    MaxTokens = 1024,
    Messages = [ new UserMessageParam { Content = "Hello, Claude" } ],
});

Console.WriteLine(message);
```

Once that works, ask one question about each feature you are assigned: does it sit behind an `anthropic-beta` header? If it does not, keep the file as shown, with `using Anthropic.Models.Messages;` and `client.Messages.Create`. If it does, switch the third line to `using Anthropic.Models.Beta.Messages;` and call `client.Beta.Messages.Create`. Each namespace defines its own `MessageCreateParams`, so the `using` line and the client path have to agree.

You will sometimes need a type whose name you do not know. Please do not open with a reflection probe or a read through the XML docs. Start from the program above, add the fields your feature needs, and write the type name that the SDK's naming pattern suggests. For example, tool definition classes are named `Tool*` in the non-beta namespace and `BetaTool*` in the beta one. Then build. A wrong guess shows up in the compiler output, and correcting it there gets you to working code sooner than researching names first.